**Q: Zoom scopes for reading all users or all meetings?**

Those are admin scopes. A scope is a permission that a Zoom OAuth app requests, and the admin ones carry an `:admin` suffix. The authentication guide of the Zoom plugin for Claude lists four of them:

- `user:read:admin` reads all users.
- `user:write:admin` manages all users.
- `meeting:read:admin` reads all meetings.
- `account:read:admin` reads account settings.

So reading all users takes `user:read:admin`, and reading all meetings takes `meeting:read:admin`. The guide lists the versions without the suffix separately, as common scopes: `user:read` is described as reading the user profile, and `meeting:read` as reading meeting data.